A developer who wants Claude Sonnet 5.5 to skip up-front thinking, the reasoning that precedes its response, should not reach for the `disabled` type. For requests with the effort level at high or below, Anthropic directs developers to a different value in the `thinking` parameter:

```
thinking: {"type": "between_tools"}
```

On this model, then, `between_tools` takes the place of `disabled` as the way to switch off up-front thinking.